`Ctrl+Enter` is the Claude Code key that sends queued messages without waiting. Queued messages are ones you submitted with `Enter` while Claude was working. Pressing `Ctrl+Enter` sends them right away, and if you had a draft typed in the input box, that draft is queued behind them. The key requires Claude Code v2.1.275 or later. In shell mode, the input mode entered with the `!` prefix, it only queues your command. Terminals that don't report extended keys deliver it as plain `Enter`; `Ctrl+X Ctrl+S` works in any terminal.